Saving in Blender is the moment when Claude's changes reach the disk. Until then, they exist in the running session, since Claude works on the open scene by way of Blender's Python API and does not modify the .blend file itself. This is how edits behave when Claude Desktop is linked to Blender with the Blender connector.